Claude Tag channel managers, the Enterprise plan members who set up specific Slack channels without the Owner role, need the **Custom roles** access level. In some organizations neither usual path gets them there: the Members page won't change a level, and being added as a manager triggers no move. That's the case when an identity provider manages access levels. The answer is an identity provider group that contains the managers and is mapped to **Custom roles**.